A build engineer wants his pipeline to record what was published each time it uploads new plugin files, and he needs to know what the server sends back so he can parse it.

His pipeline calls Create Plugin Version in the Plugins API (Claude Enterprise organizations only, using an Admin API key with the `write:plugins` scope). Success comes back as HTTP 200 with a JSON PluginVersion object, which describes the stored version. It has twelve fields: `id`, `components`, `content_scan`, `created_at`, `created_by`, `description`, `display_name`, `manifest_version`, `plugin_id`, `reach`, `release_notes` and `type`. The value of `type` is always `"plugin_version"`.

His parser should tolerate null in `components`, `content_scan`, `created_by`, `description`, `display_name`, `manifest_version`, `reach` and `release_notes`. The response does not say which version members receive; to learn that, he reads the Plugin back.